**Coordinator looks idle, session still says `running`. Why?**

Another thread may still be working. In a Claude Managed Agents multiagent session (beta), the coordinator delegates to subagents, and each agent runs in its own thread with its own `status`. Session status aggregates those thread statuses: if any thread is `running`, `session.status` is `running`. A single busy subagent is enough, whatever the coordinator is doing.

To see which thread is active, list them with the Python SDK and check each one's `status`:

```python
client.beta.sessions.threads.list(session_id)
```

A workflow run that is running (a job started through dynamic workflows) also keeps the session `running`, even while none of its threads is working.